What comes back from Claude, which instructions go in, and whether the restrictions still hold over time are three separate questions for a product team. Each has a matching group of measures on Claude Platform: guardrails that limit output, guardrails that limit instructions, and guardrails that keep limits working. These groups cover the guardrails that make an offering non-promptable, a status that requires limits enforced by the product and not only a system prompt.